A developer checking whether any one part of Claude Managed Agents qualifies for HIPAA gets the same answer for each part: it does not. The ineligibility is set for the product as a whole and reaches every sub-feature. That includes the beta capability in which an agent writes a multi-agent program, called a workflow, and starts runs of it, known as dynamic workflows.